**Where do I find the actual calendar deadlines for the next MCP spec release?**

Check the releases page at https://voting.modelcontextprotocol.io/p/releases. Release managers for the Model Context Protocol (MCP) specification publish the exact milestone dates for each release there at the start of planning, which begins 8 months before the release.

The milestones themselves are defined as intervals before the release date, such as soft freeze at 2.5 months or hard freeze at 1 month. Those intervals are measured in calendar months. You can use them to estimate a deadline, but the releases page gives the exact date for a particular release.